A translation agency's project assistant calls the agency's glossary lookup through the Claude API. Its developer wrote a continuation check that lists one finishing value, `"end_turn"`, and keeps looking for lookups to run in every other case. Some jobs reach that code with nothing to run.

The check is the wrong way round. In the client tool loop, only `"tool_use"` keeps things going: while `stop_reason == "tool_use"`, the application runs the tools and continues the conversation. Any other stop reason exits the loop, for example `"end_turn"`, `"max_tokens"`, `"stop_sequence"` or `"refusal"`.

Leaving the loop doesn't always mean that the translation is ready. At that point Claude has either produced a final answer or stopped for another reason that the application should handle, so the assistant should inspect `stop_reason` on exit before delivering anything to the project manager.